An entry in an assistant message's `artifacts` array carries two identifiers, and the Claude Compliance API's Download artifact content and Get artifact metadata endpoints take the `version_id`:

```json
{
  "id": "claude_artifact_01HqRsTuVwXyZa2BcDeFgH4J",
  "version_id": "claude_artifact_version_01KmNpQrSt3UvWxYz5AbCdEfG",
  "title": "Dashboard Requirements Draft",
  "artifact_type": "text/markdown"
}
```

The `id` stays stable while the artifact is revised in a Claude Enterprise chat, and it is not the value to pass. Every new version receives a `version_id` of its own, which selects that version's text or metadata.